**Baking Agent Proxy trust into a runner image**

A Claude Code self-hosted runner image can carry the CA certificates of the self-hosted Agent Proxy (public beta). The build copies them into the system certificate folder, refreshes the system bundle, joins them into one PEM file, and sets three variables:

```dockerfile
COPY interception-ca.crt serving-ca.crt /usr/local/share/ca-certificates/agent-proxy/
RUN cd /usr/local/share/ca-certificates/agent-proxy \
 && ! grep -q 'PRIVATE KEY' ./*.crt \
 && (for f in ./*.crt; do [ "$(grep -o -- '---BEGIN' "$f" | wc -l)" = 1 ] || exit 1; done) \
 && chmod 755 . && chmod 644 ./*.crt \
 && update-ca-certificates \
 && cat ./*.crt > /etc/ssl/agent-proxy-cas.pem \
 && chmod 644 /etc/ssl/agent-proxy-cas.pem
ENV NODE_EXTRA_CA_CERTS=/etc/ssl/agent-proxy-cas.pem \
    SSL_CERT_FILE=/etc/ssl/certs/ca-certificates.crt \
    REQUESTS_CA_BUNDLE=/etc/ssl/certs/ca-certificates.crt
```

This block belongs ahead of `ENTRYPOINT` and of any `USER` line. With a VM proxy, the CA script left the inputs in `/etc/agent-proxy`. Take nothing from there to the Dockerfile's folder except `interception-ca.crt` and `serving-ca.crt`.